**The Outcome grader as the per-run eval**

The Outcome grader in Claude Managed Agents scores every session against the rubric, according to the launch-your-agent skill, which concludes that no separate eval product is needed. The verdict, such as `satisfied` or `needs_revision`, is recorded with an explanation in the session's `outcome_evaluations[]`. Session `usage` supplies cost per case alongside quality. A golden-set pass, meaning a run over known-good test cases, is N sessions on one pinned agent `version`, one session per case.